A principal investigator needs a complete study document that colleagues and other stakeholders can review, and he wants to know which parts get written in which order.

Full Protocol Mode of the clinical-trial-protocol-skill, in Anthropic's life-sciences repository, runs Steps 0-5 in sequence:

- Step 0, Initialize Intervention: collects device or drug information.
- Step 1, Research Similar Protocols: finds similar trials, FDA guidance and published protocols.
- Step 2, Protocol Foundation: generates protocol sections 1-6 (foundation, design, population).
- Step 3, Protocol Intervention: generates sections 7-8 (intervention details).
- Step 4, Protocol Operations: generates sections 9-12 (assessments, statistics, operations).
- Step 5, Generate Protocol: creates a professional file ready for stakeholder review.

The statistics he cares most about therefore appear in Step 4, after the design, population and intervention details have been written.